An agent on Claude Managed Agents may need to find records by meaning, by keyword, by both at once, or by following relationships. In the MongoDB Atlas fraud-review cookbook, each need maps to a retrieval pattern placed in the agent's custom tools. Meaning maps to `$vectorSearch`, keywords to `$search`, and relationships to `$graphLookup`. The combined case fuses vector and full-text results with reciprocal rank fusion, or RRF, through `$rankFusion` (MongoDB 8.0+). The documents being searched are also the ones the agent reads, writes and stores its decisions in.